How much of a private equity target's revenue comes from its top 10, 20 and 50 customers is one test of revenue quality. Another is the split among recurring, non-recurring and professional services revenue. Contracts give a third view: annual contract value (ACV) distribution and the shares that are multi-year or auto-renewing. A fourth follows each annual cohort, or vintage, to see how its annual recurring revenue (ARR) retains and grows. Named revenue concentration, revenue by type, contract structure and ARR by cohort, these sit beside the ARR bridge in Anthropic's `unit-economics` skill, part of the anthropics/financial-services private-equity plugin.